**Q: Going through Zoom's classic scopes, it looks to me like the calendar write scopes have no read APIs at all, unlike the account write scope. Did I read that properly?**

You did. In the classic scopes reference of the Zoom plugin in Anthropic's knowledge-work-plugins repository, `calendar:write` and `calendar:write:admin` list no get, list or freebusy query APIs. Those appear only under `calendar:read` and `calendar:read:admin`.

The Account category is arranged differently. There, `account:write:admin` lists get APIs such as "Get account settings" and "Get locked settings" alongside update APIs such as "Update account settings". The descriptions match this difference: the calendar write scopes say "Manage calendar", while `account:write:admin` says "View and manage account info".